A response parser built for Claude Haiku 4.5 may grab the opening content block and show it to the user as the answer. With Claude Haiku 5.5 that shortcut is no longer safe in Messages API code, and it is one of the items to fix for every starting Haiku model. The parser should look at what kind of block each one is and choose accordingly, selecting blocks by their `type`.